Stitch counts in a knitting pattern generator sit in a gray zone: resizing a sweater takes a few multiplications, so Claude sometimes computes them in the sandbox and sometimes just states them. The developer wants each resized pattern checked by an actual run.

With the code execution tool on the Claude API, models such as `claude-opus-5-6` decide for themselves whether a request benefits from running code, and simple arithmetic gets a direct answer. The lever for a borderline case is the wording of the prompt. Explicit requests to "run," "compute," or "execute" lead Claude to run code, and so does a phrase like "run code to verify this."

```python
import anthropic

client = anthropic.Anthropic()

response = client.messages.create(
    model="claude-opus-5-6",
    max_tokens=4096,
    messages=[
        {
            "role": "user",
            "content": "Resize 96 stitches from size M to L at 1.125x, keeping a multiple of 4. Run code to verify this.",
        }
    ],
    tools=[{"type": "code_execution_20250825", "name": "code_execution"}],
)
```

This Python SDK request includes both the tool and the explicit instruction.